**Briefing: "Claude Code in an Hour: A Developer's Intro"**

**Format.** This Anthropic webinar is offered on demand and is described as a hands-on session. Its featured speakers are Harry Liu and Ali Shazal, both listed as Applied AI at Anthropic, and Emily Gray, listed as GTM at Anthropic.

**Audience.** The session is built for developers who are new to Claude Code but who already have some coding experience and are comfortable in a terminal. AI expertise is not a requirement. Anthropic asks one thing of attendees: that they "bring a codebase you care about."

**The product.** Anthropic's page for the webinar presents Claude Code as a way to delegate real coding work directly from the terminal. It names four kinds of work that a developer can hand over:

- exploring codebases
- writing and running tests
- fixing bugs
- committing code

The same description says that Claude Code does this while keeping the developer in control at every step.

**Content.** The speakers walk through how Claude Code actually works under the hood, and they show it tackling a real development task from end to end in a live demo. That demo follows one complete task through exploring code, debugging, testing and shipping a commit. According to the webinar page, attendees leave with everything they need to start using Claude Code today.